**Is there a standard outline for reporting a preserved-thinking audit?** *My lead wants a document, and all I have is replay logs from our Claude Opus 5.5 agent.*

Yes. Preserved thinking on the Claude API ties each `thinking` block to the conversation that produced it, so editing an earlier turn invalidates the blocks after the edit. The migration report uses eight sections, in this order:

1. Scope, traffic classes, platform and model, enforcement status and quality bar
2. Baseline
3. Causes found
4. Changes
5. Causes measured and decided
6. Reasoning lost by routing
7. Production setting, CI replay and alert
8. Next step or approvals needed

The section order and the columns of the causes table are required. Everything else in the layout is flexible.